**Porting a raw metadata request to the SDK**

Code that looks up a file's metadata with a hand-written `GET /v1/files/{file_id}` request is calling GetFile in the Claude Files API. When that code moves to the SDK, the method to look for is named `retrieve_metadata`. Any part of the program that needs the file's actual content must make a different call, since content comes from DownloadFile and not from the metadata method. The Files API has left beta, so no `anthropic-beta` header is involved.